Extensions in the Model Context Protocol (MCP), specification version 2026-07-28, are optional additions that bring modular, specialized or experimental functionality beyond the core protocol. They are always opt-in, and both client and server must explicitly support them. Support is negotiated through capabilities: a client (the connector in the host LLM application) declares them on each request, and a server declares them in its `server/discover` result.